"Claude flags tool results as prompt injection" describes a tool use problem on the Claude API with two recognizable symptoms. In the first, Claude refuses to act on the tool result. In the second, it asks the user to confirm instructions that came from the result. The likely cause of either is that the application delivered its own instructions inside `tool_result` content, the block that returns a tool's output. Claude is trained to view instructions there as potentially untrusted third-party content.